# Questions and answers: reading a List Plugins response

These answers cover List Plugins (`GET /v1/organizations/plugins`) in the Claude API. It is part of the Plugins API, which serves Claude Enterprise organizations only and excludes those with HIPAA readiness enabled.

**What does the simplest call look like?** It needs the URL, a version header and the key as a Bearer token:

```bash
curl https://api.anthropic.com/v1/organizations/plugins \
    -H 'anthropic-version: 2026-10-21' \
    -H "Authorization: Bearer $ANTHROPIC_API_KEY"
```

**Why do members' own Plugins show up?** The endpoint lists the Plugins created under the organization, most recent first. That spans the organization's plugin marketplaces and members' personal plugin marketplaces alike.

**Can I see only one of those groups?** Yes. Add `owner_type=organization` for the organization's marketplaces, or `owner_type=user` for personal ones.

**Which fields does a Plugin have?** An example object has `type` set to `"plugin"` and an `id` beginning `plugin_`. It names and describes itself through `name`, `display_name`, `description` and `components`, where one component has the type `skill`. It includes `owner`, `created_by` and `marketplace_id`, along with `content_scan`, `reach` and `organization_installation_preference`. Version fields are `manifest_version`, `latest_version_id`, `served_version_id` and `served_version_pinned`, and the two version IDs begin `pluginver_`.

**How do I list the rest of a Plugin's marketplace?** Copy the object's `marketplace_id` value, which begins `marketplace_`, into the query parameter of the same name, as in `?marketplace_id=marketplace_01HxQ3v9KpZ2mTn8RwLc4Ys7`. Only Plugins in that marketplace are returned.